**Q: Agent SDK system messages: what kinds exist, and how do I tell them apart?**

In the Claude Agent SDK, `SystemMessage` reports session lifecycle events, and its `subtype` field says which event occurred. There are four values:

| `subtype` | Meaning |
| :- | :- |
| `"init"` | Session metadata for the run |
| `"compact_boundary"` | Fires after compaction |
| `"informational"` | A plain-text status banner from the loop |
| `"worker_shutting_down"` | The host is exiting, or Remote Control disconnected |

If you want the run's metadata, look for `"init"`. If you need to know that compaction took place, watch for `"compact_boundary"`. TypeScript users should note a typing difference: only `"init"` falls under `SDKSystemMessage`, and the other three are separate types in the `SDKMessage` union.